`channelsEnabled` and `allowedChannelPlugins` work together in Claude Code's `managed-settings.json`. The first allows channels for the organization, and the second lists the channel plugins permitted to push messages into sessions, replacing the default Anthropic allowlist. This configuration turns channels on and permits only the `telegram` plugin from `claude-plugins-official`, the official Anthropic marketplace:

```json
{
  "channelsEnabled": true,
  "allowedChannelPlugins": [
    { "marketplace": "claude-plugins-official", "plugin": "telegram" }
  ]
}
```